The docx skill in the resume-generator demo of the anthropics/claude-agent-sdk-demos GitHub repository defines a tracked changes workflow, part of what it calls redlining, for reviewing Word documents. The workflow has six steps. Claude first gets a markdown representation of the document, then identifies and groups the changes, reads the documentation and unpacks the file, implements the changes in batches, packs the document back into a .docx file, and finishes with a final verification. Tracked changes are recorded in the document's XML with `<w:ins>` tags for insertions and `<w:del>` tags for deletions.